**Q: I assumed that listing my Claude API batches shows the oldest first, like a queue. Is that so? And how do I add or remove one?**

The order is the reverse: the most recently created batches are returned first. A Message Batch is a batch of Message creation requests, and the Claude API beta reference gives these endpoints for creating, listing and deleting:

```
POST   /v1/messages/batches
GET    /v1/messages/batches
DELETE /v1/messages/batches/{message_batch_id}
```

The POST creates a Message Batch by sending the batch of requests. The GET on the same path lists all Message Batches within a Workspace, newest at the top. The DELETE removes the one batch whose ID replaces `{message_batch_id}`.